`Invalid claude_file_id format` is the 400 `invalid_request_error` message of the Claude Compliance API's file endpoints, `/v1/compliance/apps/chats/files/*`. A `claude_gen_file_...` ID triggers it:

```text
Invalid claude_file_id format: 'claude_gen_file_01TbR8wAcCeFhJkLnPqStUvX'
```

These endpoints do accept IDs from the `files` array, IDs of project files (`claude_proj_file_...` included), and the `claude_file_...` IDs found in a chat message's `generated_files` array. For content or metadata of a `claude_gen_file_...` file, call `/v1/compliance/apps/chats/generated-files/*`.